**Side by side: `cleared` and `lapsed` in Security posture activities**

An attestation is the value that an organization records for a security control on the Security posture page. In the Compliance API's Activity Feed, two `action` values of the `org_security_control_attestation_updated` activity report that an attestation is over.

| | `cleared` | `lapsed` |
| --- | --- | --- |
| Cause | A person removed the attestation | It ended automatically |
| `actor` | `user_actor` | `system_actor` |
| `status` | Absent | The value that ended, equal to `previous_status` |
| `created_at` | When the person made the change | When the change was recorded, possibly after it happened |

A `cleared` activity also lacks `review_date`, the attestation's end date.

The `lapsed` column takes more care to read. It is triggered by a mismatch: the check result, or the control's current value, no longer agrees with what the attestation was saved against. An administrator need not have touched anything, since Anthropic rewording the current value is enough. The value that ended may be `completed`, `accepted_risk` or `control_failed`.

Its timestamp is also a weaker clue. Suppose a `lapsed` activity is stamped 14:10 UTC. The cause may lie earlier, so an analyst searching for it should not confine the search to 14:10. A `cleared` activity with that stamp does mean that a person acted at 14:10.

Coverage is incomplete in two ways. An attestation of a manual control never receives a `lapsed` activity, and some changes that could end an attestation produce none either.

What follows a lapse can surprise an integration. When a person then saves the same value again, the action is `renewed`, not `attested`. That `renewed` activity, like the `lapsed` one before it, shows matching `status` and `previous_status`, so `action` is the field that separates them.